Customers of a market research service are waiting too long for results. The engineer responsible, Amara, notices that her AI agents run one after another even though none of them uses another's output.

The pattern for this case is the parallel workflow, as Anthropic describes it in "Common workflow patterns for AI agents—and when to use them" (March 5, 2026). Independent tasks are distributed across multiple agents that execute simultaneously. The agents don't hand off work to each other. Each processes its share independently, and the outputs are then aggregated or synthesized. Anthropic likens this to the fan-out/fan-in pattern from distributed systems.

Amara's job can complete faster when the tasks don't depend on each other. The tradeoff is that it costs more, because of multiple concurrent API calls, and it requires an aggregation strategy, meaning a plan for merging the results.